**Q: Sent the `echo laptop1-capture-check` test prompt from Claude Desktop. What do I grep for, and where?**

Run the search in a terminal on the collector's host, about ten seconds after Claude replies. For logs from Claude Desktop on third-party (3P) that the OpenTelemetry Collector stores in `/var/log/claude-otlp`, the command is:

```bash
grep -rohE '(prompt|tool_input)"[^}]*laptop1-capture-check' \
  /var/log/claude-otlp | sort -u
```

This tests content capture, meaning whether the device sends what people type and the inputs of Claude's tools. If your test prompt used another name in place of `laptop1`, put that same name in the pattern. A result starting with `prompt` means `userPrompts` is on, and one starting with `tool_input` means `toolDetails` is on.